A community theater wants a ticket-sales recap prepared at the same hour each night during a show's run, then nothing for the weeks between productions. The volunteer developer is the scheduler at present: he starts the agent from his phone when he remembers.

Scheduled deployments are the Claude Managed Agents (beta) feature for running an agent on a recurring cron schedule. The feature works with deployments and deployment runs, which the SDK exposes as `client.beta.deployments.*` and `client.beta.deployment_runs.*`, adding the `managed-agents-2026-04-01` beta header automatically.

Between productions, the theater can pause the deployment. Auto-pause also exists, so it is worth checking for when expected recaps stop. To keep nightly runs within a small nonprofit's means, deployment budgets cap the spend.